One dropped thinking block can appear to be two if the history was shortened between requests and the block moved to another index. That double count happens in Claude API preserved-thinking measurements that identify blocks by the `path` of an `input_transformations` entry (the API's report of a dropped block), since paths change with truncation and compaction. Use the path only to look the block up in the body you sent. The stable identity is the block's `signature`, or `data` in the case of `redacted_thinking`.